Elevator technicians consult a field assistant whose instructions open with a "generated at" line, filled in on every call. The long service guide below that line is never read from cache.

Prompt caching works only when the start of a prompt is byte-for-byte identical to a recent request. Cache diagnostics on the Claude API reports this pattern as `system_changed`: the `system` parameter differs from the previous request, typically because a timestamp, request ID or other per-request value was interpolated into it. The system prompt should be a byte-stable constant, and the changing value belongs in the `user` message about to be sent. In Python:

```python
messages.append({"role": "user", "content": f"Time: {now}\n{question}"})
response = client.beta.messages.create(
    model="claude-opus-5-6",
    max_tokens=1024,
    cache_control={"type": "ephemeral"},
    system=SYSTEM,
    messages=messages,
    diagnostics={"previous_message_id": prev_id},
)
```

Here `SYSTEM` never varies, `now` is the timestamp, and `prev_id` is the previous response's `id`.